# Design note: scheduling a job that depends on MCP tasks

**Goal.** Run a weekly build through a claude.ai connector whose tool works only as an MCP task. An MCP task is a long job that the MCP server runs itself while Claude Code follows its status.

**Option A: a Claude Code cloud scheduled task, Anthropic-hosted.** Tool calls can become MCP tasks here when you create the scheduled task yourself.

**Option B: a Claude Code cloud scheduled task, self-hosted.** Expect calls without MCP tasks in self-hosted environments. The same holds for chats and Cowork sessions in organizations that have HIPAA or zero data retention enabled. In such cases a tool that needs tasks belongs in a terminal session.

**Option C: recurring work scheduled from a chat or from Cowork.** MCP tasks reach only some accounts here, as they do for new unified Claude experience chats on the Free plan. An account has no setting that switches them on. If the task-only tool fails in one of these places, run it from a terminal session on a paid plan.

**Constraint on all three options: questions.** An MCP task can ask you for input, and none of the scheduled options lets you reply. Answering is unavailable in Claude Code's cloud scheduled tasks, in recurring work scheduled from a chat or from Cowork, and in the **Cowork** option itself. If Claude reports that a question cancelled the MCP task, whether there or in any other session or chat, restart the task from an interactive terminal session.

**Decision.** Use option A if the build tool runs without asking anything. Run the build from an interactive terminal session if it asks questions.